**Should our config validator reject non-English characters in domain lists?** I'm writing a check for the `allowed_domains` and `blocked_domains` values we pass to Claude's web search and web fetch tools.

Have it reject anything outside ASCII. Unicode characters in domain names can bypass the Claude API's domain filters through homograph attacks, where a character from another alphabet stands in for one that looks the same. Compare `аmazon.com`, spelled with a Cyrillic `а`, to `amazon.com`: they look identical, yet they are different domains.

Keep both allow lists and block lists ASCII-only. Run the check over the entries you already have as well, since existing lists should be audited for non-ASCII characters.